A machine-learning engineer's company reaches Claude through Vertex. She has heard about the Claude Code mode in which a classifier evaluates Claude's actions, and she asks whether she can use it through her cloud provider.

The feature is auto mode, and Claude Code 2.1.158 made it available on Bedrock, Vertex and Foundry. The release attached two conditions. The models named were Opus 4.7 and Opus 4.8, and the feature was opt-in on those providers, enabled by setting an environment variable:

```bash
CLAUDE_CODE_ENABLE_AUTO_MODE=1
```

With version 2.1.158 installed, one of those two Opus models selected and the variable set to `1`, she had auto mode available on Vertex. A colleague on Bedrock or Foundry would opt in with the same variable.